# Decision guide: build and device trouble with the Zoom Video SDK in Flutter

Zoom's partner-built Claude plugin, published in Anthropic's knowledge-work-plugins GitHub repository, has a Video SDK skill with a troubleshooting guide for Flutter. Four of the guide's topics concern a running app: join failures, SDK initialization failures, inconsistent event callbacks and media controls. The other three, which this page sorts by symptom, concern the platform, the build and the device: platform-specific issues, an Android compile error, and ADB (Android Debug Bridge) connection issues.

**Does the Android build fail in generated plugin registration?**
Look for a missing `us.zoom.sdk.ZoomVideoSDKDelegate`. This is the compile error `ZoomVideoSDKDelegate not found`, and the guide's fix is to add the Zoom Video SDK Android dependencies in the host app module. The file is `android/app/build.gradle.kts`, or the Gradle Groovy equivalent. A local plugin path dependency does not remove the step; the guide requires it in that case too.

**Is the issue specific to iOS or Android?**
Confirm that the iOS/Android native setup and the package versions match.

**Did a plugin version or a native version change?**
Rebuild clean. The guide gives this advice for a change of either kind.

**Is wireless debugging to a physical device being set up?**
Make sure that both steps are done, in order: `adb pair`, then `adb connect`.

**Did the ADB connection drop?**
Rerun the connect command, then verify it with the device listing:

```bash
adb connect <ip:connect-port>
adb devices -l
```